In Anthropic's Python SDK, `external_storage.list()` sits under `client.beta.organization`. It returns External Storage entries, the Claude Admin API's term for registered buckets, such as those a customer holds for Enterprise Frontier Safeguards (EFS). The `user_profile_ids` argument selects the customer, the call needs an Admin API credential, and the result can be iterated in a `for` loop:

```python
client = anthropic.Anthropic()

storages = client.beta.organization.external_storage.list(
    user_profile_ids=["uprof_011CZkZCu8hGbp5mYRQgUmz9"],
)

for storage in storages:
    print(storage.id)
```